"Isn't a 403 just a permissions hiccup?" asks a developer writing the alert runbook for an event-photography platform. Not always. `axt-verify`, Anthropic's open-source verifier for the Access Transparency transparency log (beta), requests an inclusion proof, the evidence that an event is committed at its index in the signed log. Three proof problems end in exit status `1`, a verification failure:

- The proof is refused with `400`, `401`, or `403` for an event the Activity Feed served you.
- The returned proof is for a `leaf_index` other than the one requested.
- In `events FILE`, the latest checkpoint already covered the event's index when the check began, yet no proof is served before the wait ends.

The runbook should list these as security findings, not transient errors: preserve the state file and output, then contact the Anthropic account representative or Anthropic support.